Working with Jotform forms from Claude involves connecting a Jotform account, and the forms available are the ones the user can access. The address on Jotform's side of the connection is `mcp.jotform.com`. The plugin that uses this address is Survey Builder, which Jotform Inc. makes and which is listed in the Claude marketplace.